`CronCreate`, `CronDelete` and `CronList` are the three Claude Code tools for session-scoped scheduled tasks, meaning prompts scheduled within the current session. `CronCreate` schedules a prompt that either recurs or runs once. `CronDelete` cancels a session-scoped task, which it identifies by ID. `CronList` lists all of the session-scoped scheduled tasks.